Alma is an AI nutrition coach listed in the Claude marketplace. Its listing describes three core functions: it tracks what a user eats, it monitors 25+ micronutrients per meal, and it scores diet quality in real time. The scoring, according to the listing, uses Harvard's Alternate Healthy Eating Index. Alma's tagline on the listing reads: "Your nutrition data, inside every Claude conversation."